Results from a head-to-head test of two Claude models on a moving company's quote estimator are about to decide a deployment. A teammate asks how anyone knows the requested model answered each call.

The question matters because a silently substituted model, through a provider fallback or a capacity reroute, invalidates the comparison. A runner built in the `/claude-api build-eval` layout guards against this in three ways:

1. It records `model` on each `results.jsonl` row from the response, not from its config.
2. It fails the attempt loudly when that value differs from the requested model beyond documented alias-to-snapshot resolution, where an alias resolves to a specific model snapshot. The mismatch is logged in `errors.jsonl`.
3. The aggregate is cross-checked against the provider's usage or billing records where those are exposed, because silent fallback may not appear in response fields at all.